Pull requests and repository contents are reached through different mechanisms in a Claude Managed Agents session. For pull requests, the session relies on the GitHub MCP server. For the repository itself, the session has it mounted in the sandbox where the agent uses its tools. Claude Managed Agents lists both mechanisms together under the name GitHub access.